**Briefing memo for a subscription owner: approvals and dates for Claude in Microsoft Foundry**

**Purpose.** Several things about Claude in Microsoft Foundry depend on eligibility or on a published schedule. This memo lists them for whoever owns the Azure subscription.

**Restricted models.** Claude Mythos 5.2 (`claude-mythos-5-2`), Claude Mythos 5.1 (`claude-mythos-5-1`), and Claude Mythos 5 (`claude-mythos-5`) are under limited availability. None of the three can be hosted on Azure; they run hosted on Anthropic. Claude Mythos Preview is a research preview, and only invited customers on Foundry can use it.

**A model with a retention condition.** Claude Opus 5.6 (`claude-opus-5-6`) is also hosted on Anthropic only. It is a Covered Model, a group that requires data to be retained for 30 days. The exception is a customer who qualifies to use these models with zero data retention, and the account team is the party to ask.

**Arrangements available on request.**

1. *Legacy zero data retention (Legacy ZDR).* Eligible customers can request it, and Anthropic must approve.
2. *HIPAA readiness.* This is meant for organizations that handle protected health information (PHI). Claude in Microsoft Foundry is an eligible service on the condition that the organization meets the requirements.

**Lifecycle dates.** Anthropic's Model deprecations page explains terms such as Deprecated and Retired, and the dates it publishes apply to Foundry. A model sometimes has a Foundry-specific date, in which case Deprecation history gives it. Claude Opus 4.5 (`claude-opus-4-5`) is marked deprecated on Foundry, so an owner with such a deployment should read both places.